**My action in the email-agent demo generates a long AI summary. How do I get that text to show up in the conversation?**

Call `context.addAssistantMessage(text)` from the handler. In the email-agent demo (anthropics/claude-agent-sdk-demos), a handler is the TypeScript function that executes a one-click action, and this method injects generated content into the chat. The CEO weekly summary template posts its AI summary that way. It also puts `summary`, `emailCount` and `weeksBack` in the `data` field of the `ActionResult`, the object a handler returns:

```typescript
context.addAssistantMessage(`📊 **CEO Weekly Updates Summary (Last ${weeksBack} weeks)**\n\n${summary}`);

return {
  success: true,
  message: `Summarized ${emails.length} CEO weekly updates from the last ${weeksBack} weeks`,
  data: {
    summary,
    emailCount: emails.length,
    weeksBack
  }
};
```

The full text goes to the chat and into `data`, while `message` stays a one-line status.